A streamed thinking block in the Claude API opens with an empty `thinking` string, streams `thinking_delta` events, sends one `signature_delta`, and closes with `content_block_stop`. The opening event looks like this:

```sse
event: content_block_start
data: {"type":"content_block_start","index":0,"content_block":{"type":"thinking","thinking":"","signature":""}}
```

A `redacted_thinking` block, which holds encrypted reasoning with no text, behaves differently. It arrives whole in `content_block_start`, and an estimated token count can follow it.